With her pull request waiting on checks, a mobile developer named Amara wants to start the next ticket in the same folder and wipe the conversation first. Either step would end the Claude Code watch on her pull request, the ongoing work that Claude does after `/ship`'s review or after `/steward`.

A watch ends if she checks out another branch or changes git's settings. It also ends when the session ends, when she starts another watch or a `/loop` with a task, and when she runs `/clear`, `/resume`, or `/branch`. Plan mode ends it as well, if the session is in plan mode when Claude next checks the pull request.

To begin the next ticket safely, she works in another folder, such as a second clone of the repository, and opens another Claude Code session there.